**I assume connecting Savri to Claude means generating an API key and pasting it somewhere. Right?**

No, there is no key to paste. The Savri Claude Connector, which links Claude to the Savri web analytics platform, authenticates with OAuth 2.0 with PKCE. Savri's listing in the Claude marketplace puts the practical result in five words: "no API keys to copy." You authorize the connector through a consent step instead, and that step is where, according to the listing, read scopes and write scopes are granted separately.